Podcasts, automations, segments, products and monetization data are the parts of a beehiiv workspace that one Claude marketplace listing says Claude can reach, along with the rest of the user's beehiiv ecosystem. The stated purpose of this direct connection is "delivering deeper insights and more tactical support for your business," and users are invited to streamline their operations with it. These claims come from the listing for the beehiiv connector.